**What does the pyright-lsp plugin actually do for Claude Code?**

It gives Claude Code a Python language server, namely Pyright. The "lsp" in the plugin's name refers to that language server role. According to its README, pyright-lsp provides two things: static type checking, meaning that types are checked by analyzing the code without running it, and code intelligence.

The plugin sits in the `plugins` folder of Anthropic's `anthropics/claude-plugins-official` repository on GitHub, at `plugins/pyright-lsp`. That folder holds the internal plugins that Anthropic develops and maintains. The same repository also serves as the `claude-plugins-official` marketplace for Claude Code.